**Two copies editing the same files**

Oleg, a game developer, is midway through a physics rewrite with Claude Code and wants a duplicate of the conversation to try another approach. When he last did this, the duplicate changed files the first session was still editing.

The `/fork` command makes that copy, which appears as a row in agent view (research preview). Before v2.1.221, the copy received no instruction to keep apart and could end up editing the original's worktree or checkout. Claude Code v2.1.221 began instructing the copy to isolate its work: to create a worktree of its own (a separate git checkout) before making code changes, to stay out of the original session's worktree, and to base a new branch on the original's branch when its task builds on that work. Further conditions govern exactly when these apply. Oleg should run `/fork` on v2.1.221 or later.